**Checking on a Claude Platform telemetry destination**

*Telemetry destination created for API tracing. Which response fields should I read to see how it's doing?*

Look at `state` and `delivery_health`. Both fields are included in responses from the telemetry destinations API on Claude Platform, the beta, organization-level API with create, list, update, delete and test requests for telemetry destinations and their workspaces. A destination is the thing you add when setting up OpenTelemetry API tracing, and since API tracing can have delivery errors, `delivery_health` is a field worth reading alongside `state`. Note the exact spelling, with an underscore in `delivery_health`. The telemetry destinations API reference on platform.claude.com describes these two fields together with the other response fields and every request field.